**Running code when a session begins, ends or is set up**

Starting logging and telemetry as a session initializes, removing temporary resources as it terminates, and running initialization tasks during session setup or maintenance each map to a hook event, a trigger for your callback, in the Claude Agent SDK. In that order, the events are `SessionStart`, `SessionEnd` and `Setup`. The TypeScript SDK has them, while the Python SDK has none of the three.